The Synthflow plugin for Claude, which connects to the Synthflow AI voice-agent platform, ships with two skills and one extra connector. The skills are named call-review and prompt-review: the first audits a voice agent's recent calls, and the second checks a voice-agent prompt before deployment. The connector is docs-search, which lets Claude look up Synthflow setup and features.